Moving C# code over to Claude message batches starts at the top of the file. Batch work has a namespace of its own in the Anthropic C# SDK, imported next to the general `Anthropic` and `Anthropic.Models.Messages` namespaces. From .NET, Anthropic's example program also pulls in `System`, `System.Linq` and `System.Threading.Tasks`. The batch namespace is `Anthropic.Models.Messages.Batches`, and once the imports are in place a target-typed `new()` creates the `AnthropicClient`:

```csharp
using Anthropic;
using Anthropic.Models.Messages;
using Anthropic.Models.Messages.Batches; // batch-specific
using System;
using System.Linq;
using System.Threading.Tasks;

AnthropicClient client = new();
```